Working with Claude's tool use from inside Anthropic's Console became possible on November 20, 2024. A developer interested in having Claude call tools could, from that date, find the feature supported in the Console as well. The part of the Console that received this support was the Workbench, also called the Console Workbench, at console.anthropic.com/workbench.